**I've built a few generate-and-review loops before, and the reviewer always goes easy on work it watched being made. With Claude Managed Agents outcomes, do I set up my own judge, and how is that bias handled?**

You don't have to build a judge. When you define an outcome in Claude Managed Agents (beta, header `managed-agents-2026-04-01`), meaning a description of the desired end result plus a rubric of criteria, the harness provisions a grader automatically. The grader's job is to evaluate the artifact, such as a spreadsheet the agent built, against your rubric.

The bias you describe is addressed by isolation. The grader runs in a context window separate from the main agent's, so that the agent's implementation choices don't influence the evaluation.